"Menus last updated Monday" seemed a harmless line to prepend to what a hotel concierge bot's lookup tool returns. Since the developer added it, every lookup fails with a validation error.

The tool sends its findings to the Claude API as `search_result` blocks (citable text with a source and title) inside a `tool_result`. Once any block in a `tool_result` content array is a `search_result`, all of its blocks must be. User messages allow mixed block types, but tool results don't. The note belongs inside one search result's own `content` array, where it also becomes citable:

```json
{
  "type": "search_result",
  "source": "https://example.com/dining/terrace",
  "title": "Terrace Restaurant Menu",
  "content": [
    { "type": "text", "text": "Dinner is served from 6 pm." },
    { "type": "text", "text": "Menus last updated Monday." }
  ],
  "citations": { "enabled": true }
}
```

The `tool_result` now contains only `search_result` blocks, which satisfies the rule.